A gardening advisor built on Claude Opus 4.1 predicts each conversation's input size by adding up only the visible questions and answers. The spreadsheet matched usage well until the team tried Claude Opus 5.6, where season-long threads about tomato blight come in above the prediction.

One reason lies in thinking blocks, which hold the model's reasoning for a turn. Claude Opus 4.1 strips the thinking blocks from earlier turns. On Claude Opus 5.6, those blocks stay in context and count as input tokens.

The estimate for Claude Opus 5.6 therefore has to include earlier turns' thinking alongside the visible text. A second change affects the same spreadsheet: coming from Claude Opus 4.1, the same text can take up to about 35 percent more tokens on Claude Opus 5.6, so check client-side estimates against token counting.